**Nobody on our team remembers adding a Google Drive connector, and the API says a "system_actor" created it. What is that?**

A `system_actor` in a connector's `created_by` field means an automated Anthropic process added it, with no member or API key involved. In the Claude Connectors API (beta, Claude Enterprise only), its `service` field names the process and is always set on a Connector. There are two values:

- `default-connectors` adds an organization's default connectors;
- `connector-migration` converted the organization's earlier Google integrations (Gmail, Google Calendar, Google Drive) into connectors.

If your Drive connector came from an older integration, you will see:

```json
"created_by": {"type": "system_actor", "service": "connector-migration"}
```